EFS, short for Enterprise Frontier Safeguards, makes no exception on Claude Platform for models that don't require data retention. The beta offering provides Zero Data Retention to eligible organizations using Claude's most capable models, such as Claude Fable 5.2, but its reach isn't limited to those models. Once EFS has taken effect for a workspace, a Messages API request in that workspace is covered regardless of model. Keeping such requests outside EFS means sending them through a separate workspace.